A cloud architect studying real deployments wants to understand how one education company got an AI model to work on student records. Anthropic's case study on Panorama credits the pairing of Claude with Amazon Bedrock. John Kennedy, formerly founder and CEO of Mesa (acquired by Panorama in 2023), says: "Using Claude in Amazon Bedrock addresses data security concerns completely, ensuring we fulfill our obligation to protect sensitive student information while still delivering powerful AI capabilities." That judgment of completeness is Kennedy's. The case study explains the mechanism as a combination: Amazon Bedrock's secure and private infrastructure together with Claude's security features creates an environment where Panorama can analyze student data while complying with district privacy requirements and regulations.